**Comparing Four Types in Anthropic's Beta Compliance Review API**

Anthropic's beta Compliance review API lets an organization read messages that Anthropic flagged for it to review. Several of its types are defined as a choice among named variants, where a variant is one concrete form that the type can take. The four types below differ in the question they answer and in how many variants they list.

| Type | What it describes | Listed variants |
|---|---|---|
| `BetaComplianceReviewActor` | Who a message is attributed to | `BetaComplianceReviewUserActor`, `BetaComplianceReviewAPIActor`, `BetaComplianceReviewServiceAccountActor`, `BetaComplianceReviewFederatedActor` |
| `BetaComplianceReviewFederatedActorProvider` | The cloud account that a federated actor called from | `BetaComplianceReviewAWSProvider`, `BetaComplianceReviewGCPProvider` |
| `BetaComplianceReviewContentUnavailableReason` | Why a message's content isn't returned | `BetaComplianceReviewContentNotCaptured`, `BetaComplianceReviewStoredCopyUnavailable` |
| `BetaComplianceReviewItemDetails` | What is particular to one kind of review item | `BetaComplianceReviewMessageDetails` |

The actor type has the most variants, with four. The provider type relates to one of those four kinds of actor, the federated actor, and describes the cloud account from which it called, in an AWS form or a GCP form.

The content unavailable reason also has two variants, but it deals with the message's content instead of its origin: it accounts for content that isn't returned.

`BetaComplianceReviewItemDetails` is the narrowest of the four. It carries what is particular to one kind of review item, and the only variant it lists is `BetaComplianceReviewMessageDetails`.